**`extra_usage_billing_enabled` and `extra_usage_credit_granted`**

These two activity types appear in the Claude Compliance API feed, `GET /v1/compliance/activities`. `extra_usage_billing_enabled`, the `ExtraUsageBillingEnabled` object, records that usage credit billing was enabled for an organization. `extra_usage_credit_granted`, the `ExtraUsageCreditGranted` object, records that a promotional usage credit grant was claimed. Each carries an `actor`, plus optional `id`, `created_at`, `organization_id` and `organization_uuid` fields.